A manufacturer's maintenance chatbot runs in a Claude Platform workspace that sends two kinds of content to the company's Amazon S3 bucket: Sealed Safety Data, and copies of Transcripts and Safety Cases. The team has decided that it no longer wants the copies, but the first kind should keep arriving.

Customer-owned storage with Enterprise Frontier Safeguards (EFS), in beta, has a separate setting for this. On the workspace's Data retention page in the Claude Console, the admin selects **Not copied to your storage** under **Safety Case and Transcript storage**. The **Enterprise Frontier Safeguards** card stays selected, since choosing another card would take the bucket off the workspace.

The work ends there. The remaining steps for retiring a bucket, deleting the storage destination and removing Anthropic's access, don't apply while the bucket still receives Sealed Safety Data, so the admin leaves the destination and the IAM roles in place.